The measurement budget in Claude API cost optimization is the real API spend needed to validate cost levers. An effort sweep consumes it as several configurations at several trials each. For a minimal eval, the estimate is:

```
inputs × configs × baseline cost per task
```

Grading with a model-graded judge adds its own spend. A shadow-run on live traffic sits outside this budget as a separate approval, because it roughly doubles production spend while it runs.